**Q: We set up a gateway in Claude Tag a while back, and now I'm trying to add an authorization server. The dialog says the address is already a gateway. Which address does it mean?**

The full message is "That address is already connected as a gateway. Enter your authorization server's own addresses, or remove the gateway first." It can refer to either of two values in the Claude Tag connect dialog: the token endpoint or the **Issuer URL**. One of them matches the address of a gateway connected in one of your organization's bundles.

If you entered the gateway's address by mistake, replace it with the authorization server's own addresses. If the address really belongs to the authorization server now, delete that gateway's connection from its bundle first (federated connections are managed on the **Connectors** tab), then connect the server.